**What are the browser types ending in `Config` for? I keep confusing them with the ones ending in `Input`.**

The `Config` types hold config overrides for individual browser tools in the Claude Messages API. `BrowserReadPageConfig` carries the overrides for `read_page`, `BrowserRightClickConfig` those for `right_click`, and `BrowserScreenshotConfig` those for `screenshot`.

The `Input` types are separate objects. They describe the `input` field of a tool-use block, meaning the values passed in a particular call. The `screenshot` tool, for example, has both: `BrowserScreenshotConfig` for its config overrides and `BrowserScreenshotInput` for a call's input, which is an optional `tab_id`.